`evaluation` did not always exist on Claude Managed Agents tool-use events, and events recorded before the field was added lack it. The object normally names the permission policy that produced a call's outcome. For those earlier events, derive the policy from `evaluated_permission`: read `"allow"` as the `always_allow` policy and read `"ask"` as the `always_ask` policy.